Diego's Claude Code plugin handles the same request correctly on Monday and misses a step on Tuesday, so a single try can't tell him whether it is good enough to ship.

`claude plugin eval` (Claude Code v2.1.269 or later) runs each test case three times by default, because one run of a non-deterministic agent says little. A run's score is the fraction of its graders, the pass/fail checks, that passed, weighted if weights are set. The case's score is the mean across its runs. The case passes when that score meets `--threshold`, which defaults to `1.0`.

Suppose Diego's case has two unweighted graders. Two runs pass both and score 1.0; the third passes one and scores 0.5. The mean is about 0.83, below the default threshold, so the case fails unless he sets a lower `--threshold`.